Mireille runs a small pottery studio and has asked Claude in Chrome, on her Pro plan, to update class listings on a website she has never let it touch. She wants to see each step before it happens and grant nothing lasting.

When the **New permissions required** prompt appears, the button for her is "Allow this action." It grants permission for a single action only, and Claude asks again for the next action on that site. Each edit therefore comes back to her for a decision. This is the safest option when using the extension, because she can review and approve each of Claude's actions.

The alternative, "Always allow actions on this site," removes the repeated asking but may lead to unintended actions across the website. Claude in Chrome is also available on Max, Ultra, Team and Enterprise plans.